Dynamic workflows are a fit in Claude Managed Agents when a job splits across agents or consists of many pieces. Reviewing hundreds of documents, cross-checking many sources and repeating the same step across many items are typical cases. They are best left off when the job is simple, when the agent's owner has said not to use them, or when the agent's cost has to stay down, because every agent in a run uses tokens.